An IT administrator at a school district updates a stored credential through the Claude API beta so that it covers requests it did not cover before. He sends only the changed settings and omits the secret. The update fails with HTTP status 400.

The error code is `credential_auth_required`. The Claude API's Beta reference ties it to an update that leaves the secret out while doing either of two things: letting the credential match a request that it did not match before, or changing a setting in `auth`. His update did the first.

The `details` object is a `BetaCredentialAuthRequiredErrorDetails`:

```json
{"error_code": "credential_auth_required"}
```

The missing secret is part of the condition in both cases, so he sends the update again with the secret included. He also notes that an edit to a setting in `auth` needs the secret as well.